The `--settings` flag of Claude Code can carry both the read block and an exemption from it in a single JSON value. In the command below, `blockReadsOutsideWorkingDirectories` makes Claude's file tools refuse reads outside the working directories, and `blockReadsExemptPaths` (v2.1.315 or later) leaves `/opt/shared/reference-docs` out of that block. The exemption is ignored with the `--restricted` flag, or in a background session on v2.1.323 or later.

```bash
claude --settings '{"permissions":{"blockReadsOutsideWorkingDirectories":true,"blockReadsExemptPaths":["/opt/shared/reference-docs"]}}'
```